**Q: I'm new to MCP. Which part actually decides what the messages mean, and did they invent a custom wire format for it?**

That part is the data layer protocol. In the Model Context Protocol (MCP), the data layer defines the schema and semantics shared by MCP clients and MCP servers, including the ways developers can share context from servers to clients. The RPC format was not invented for MCP: the data layer uses JSON-RPC 2.0 as its underlying RPC protocol.

Developers are likely to find this layer the most interesting part of MCP, especially its primitives such as tools, resources and prompts. Conceptually the data layer is the inner layer, and the transport layer, which carries the messages over stdio or Streamable HTTP, is the outer one.